`{"type": "custom", ...}` is the tool declaration that replaces a Claude Agent SDK function marked with `@tool` (Python) or built with `tool()` (TypeScript) when you migrate to Claude Managed Agents (beta). The declaration goes on the agent, while the function itself keeps running in your process. What changes is dispatch. The SDK called the function automatically, but a Managed Agents client has to read each `agent.custom_tool_use` event from the session, run the function, and send the output back in a `user.custom_tool_result` event.